**I like keeping YAML DRY with anchors and splitting files into several documents. Can I do that in my Claude Approvals policy?**

Splitting is out. A Claude Approvals policy file, `.claude/approvals.yml`, has to be exactly one YAML document, and Approvals refuses a file that holds more.

Anchors, aliases and `!!` tags are also a poor fit: each gets at least a warning. For reuse, the policy format offers its own mechanism, the top-level `locals` key, a map of names to values, along with a rule's `use` key, which copies a local's keys into that rule. To separate rules by area of the repository, give a directory its own policy file, such as `services/billing/.claude/approvals.yml`.